**Keeping inherited environment variables when configuring tool search**

A TypeScript agent on the Claude Agent SDK loses its inherited environment variables if it passes only `ENABLE_TOOL_SEARCH`, because what it passes becomes the entire subprocess environment. Spreading `...process.env` first prevents the loss. Python has no such risk, since its values are layered over the inherited environment. Both languages take the tool search setting through the `env` option of `query()`.

```typescript
options: {
  env: { ...process.env, ENABLE_TOOL_SEARCH: "auto" }
}
```

```python
options = ClaudeAgentOptions(env={"ENABLE_TOOL_SEARCH": "auto"})
```